**I mostly live in the terminal. Can the `ant` CLI inspect and clean up the files on a Claude Managed Agents session, or is that SDK-only?**

The `ant` CLI covers it. Three commands apply to session files in Claude Managed Agents (beta):

```
ant beta:sessions:resources list
ant beta:sessions:resources delete
ant beta:files list
```

The first shows the resources on a session, such as mounted files. The second removes one by its resource ID, which is returned when a resource is added or listed. The third is the CLI form of the Files API call `GET /v1/files`, used to list files scoped to a session, including what the agent wrote to `/mnt/session/outputs/`. Filtering that list by `scope_id` requires the `managed-agents-2026-04-01` beta header.